**`platform_signing_key_*` activity types**

Three activity types in the Claude Compliance API feed (`GET /v1/compliance/activities`) cover signing keys. `platform_signing_key_created` is logged when a new request-signing key is registered for the org. `platform_signing_key_rotated` is logged when an in-memory signing key is rotated. `platform_signing_key_deleted` is logged when a signing key is permanently deleted. Any of them can be passed to `activity_types[]`, for example:

```
GET /v1/compliance/activities?activity_types[]=platform_signing_key_rotated
```